**Q: Our company runs a couple of organizations on Claude Platform. Which one has to hold the Legacy ZDR arrangement, and do we need a particular person involved?**

A: The organization that serves end customers is the one that needs the Legacy ZDR arrangement before those customers can apply to Anthropic for zero data retention (ZDR). If that organization has none, ask your Anthropic account team. You also need an admin who can accept the terms in the Verification Portal, so find out early who that person is and how they open the portal. That admin later accepts the Platform Zero Data Retention terms.